A wedding-planning service lets two coordinators edit the instructions of its vendor-outreach assistant. One of them left the edit page open over lunch, pasted in exactly the text a colleague had already saved, and got a conflict error. The developer suspects a bug, since nothing would have changed.

This is how Claude Managed Agents behaves when an agent update includes `version`. The number must be >= 1, and the API returns a 409 if it doesn't match the agent's current version, even when the fields sent already equal the stored values.

The remedy is to re-read and retry: call `GET /v1/agents/{id}`, take `.version` from the response, and send the update again with that number.

```
POST /v1/agents/{id}

{"version": 12, "system": "You draft outreach emails to wedding vendors."}
```

Supplying `version` is the recommended default and fits interactive callers such as this edit page.